`/portfolio-status`, a skill in Anthropic's litigation-legal plugin, flags a hold gap, meaning a matter on which no legal hold has been issued, with this rule:

`status in [threatened, active, discovery, trial, appeal]` and `legal_hold.issued == false`

The list of statuses includes `threatened`. The skill's stated reason is that the preservation duty attaches at reasonable anticipation of litigation, so threatened matters are in scope.